A museum volunteer coordinator spent an afternoon working with Claude on a schedule handout, and a colleague asked her what to call the thing that had appeared next to her chat and whether it would still exist the next day.

Anthropic's name for it is an artifact. In Claude Artifacts, an artifact is anything Claude makes for a user, and that covers a design, an animation, a deck, a document, a dashboard, or a small interactive tool. It opens beside the conversation rather than inside it.

The coordinator's handout therefore stays usable after the chat ends. She can edit it, come back to it later, and share it with her colleague through a link. A small interactive tool or a slide deck made the same way would also count as an artifact, with the same options.